Claude Tag Bundles are a resource in Anthropic's beta organization API, and their endpoints sit under one base path:

```
/v1/organizations/claude_tag/bundles
```

A Bundle has a name, a description and instructions. The Plugins it holds, the GitHub repositories it grants Claude access to, its credentials and its domains are each handled through separate endpoints, at the sub-paths `/plugins`, `/repositories`, `/credentials` and `/domains` below `{bundle_id}`.